**When a Docker Compose tunnel host stops taking requests during a change**

Two events must occur before a Docker Compose host resumes accepting requests during an ordinary change to a Claude Enterprise MCP tunnel. The calls that were open have to finish, and the replacement tunnel client has to connect. Until then, new requests aren't taken there. Operators who need a single host to keep serving can, if its conditions are met, use the procedure called "Apply a change with no gap on Docker Compose".